**Q: Why is it so hard to hire people for legacy systems?**

Anthropic's Code Modernization Playbook gives two reasons in its discussion of talent acquisition and retention. One is scarcity: as software technology evolves at what the playbook calls an exponential pace, fewer technical professionals are proficient in legacy programming languages and architectures, so expertise in older systems becomes increasingly rare. The other is training. Young developers graduating from computer science programs have learned modern languages and cloud-native architectures, which makes positions that require old languages increasingly difficult to fill. The playbook counts this talent problem as one of three trends blocking digital transformation.